Someone who needs to research prior art, freedom to operate, a patent landscape, evidence of use or SEP essentiality can find a guided workflow for each of those five tasks in a single Claude plugin. The plugin is called IP Author and appears in the Claude marketplace for patent search and analysis. Whatever the workflow returns should be reviewed by qualified counsel, the listing says, because it is not a legal opinion.